**Q: Why would setting up a Slack channel through the Claude Tag API return 404?**

One cause is a failed check with Slack. Before the beta Claude Tag API sets a channel up through `POST /v1/organizations/claude_tag/slack_channels`, Claude's Slack app confirms three things with Slack: the channel is in the workspace, it is not archived, and it is visible to the app. A channel that fails this confirmation returns 404.

A separate 404, with the error code `slack_channel_set_up_environment_not_found`, arises later. It applies when the channel has been set up but `settings.environment_id` names no Environment within the organization's reach.